A document-search company offers Enterprise Frontier Safeguards (EFS) with its Claude-based product. It holds the storage bucket for some clients, while others keep a bucket in their own cloud account. The operations lead is building a review rota and needs to know whose desk each EFS Safety Case lands on.

The answer depends on who holds the bucket. When the platform holds a customer's bucket, the platform's own team reviews the Safety Cases. A customer who holds their own bucket reviews their own Safety Cases, and the platform can't respond to those.

The rota therefore covers only clients whose buckets the company holds. The support team still prepares for questions from both groups, because the platform remains its customers' contact for Safety Cases even where it can't respond to the case itself.